**Three API calls can share one allowance**

When Claude stops with `stop_reason: "tool_use"`, the client runs the tool and calls the API again with the history plus the result. If that happens twice, there have been three requests: one that introduced the user's message and two that delivered tool output. The token countdown carries straight through all three without restarting. Together they form one agentic turn, the span that a task budget covers. Task budgets are set with `output_config.task_budget` and are a Claude API beta (`task-budgets-2026-03-13`).